**Q: I send Claude one giant prompt that extracts data from a report, analyzes it and then drafts a summary email. The results wander from run to run. What should I change?**

Try prompt chaining. The term means breaking a complex task into smaller, consistent subtasks and giving each subtask its own prompt, so that every prompt you send to Claude covers a single job.

Your pipeline already has natural seams. One prompt extracts the data, a second analyzes what was extracted, and a third drafts the email from that analysis. Three focused prompts replace the single large one that tried to do everything.

Anthropic recommends this technique for making Claude's output more consistent on complex tasks. The test for each link in the chain is simple: it should ask for one subtask only.